Some research and finance jobs end in a file that can be scored against a rubric, such as an .xlsx discounted cash flow (DCF) model. The Claude Managed Agents docs pages on Outcomes and Skills both use that DCF model as their running example. An agent built this way can later take rubrics from files, produce pptx or docx variants, and refresh its output on a recurring deployment. In the examples bank of Anthropic's launch-your-agent skill, this archetype is called "Document-producing analyst".